**Q: I've shipped a couple of Zoom bots, but this one keeps failing at `SDKAuth` with `AUTHRET_JWTTOKENWRONG` on the Windows Meeting SDK. Could the meeting number inside the token be the reason?**

It could. `AUTHRET_JWTTOKENWRONG` means the JWT token passed to `SDKAuth` is invalid, and the Meeting SDK Windows reference in the Zoom plugin (Anthropic's knowledge-work-plugins repository) includes that very check: the meeting number in the JWT should match the meeting number in the join request. It lists two other checks as well. Verify that the token was generated correctly with the SDK Key and Secret, and check the token's expiration time by looking at its `iat` and `exp` values. For JWT generation itself, it points to a file named `authorization.md`.